The customer service agent for an online language school used to request a refund sign-off and get the answer right after the call. Its developer switched the sign-off to run in the background so the agent could keep reading the student's emails, and now wonders whether the security picture changed.

It did. With async tools on the Claude API, a tool's result can appear much later in the conversation than its call. That gap raises the chance that someone can use prompt injection, meaning planted text that tries to steer Claude, to make fake text look like a tool's result. Suppose a student writes an email styled as the refund approval, and it arrives in the email tool's output. If Claude treats it as real and nothing else checks, the money goes out. The school's own code must therefore verify the approval before it pays.